CLAUDE.md, the project instruction file for Claude Code, should stay under 200 lines, have an owner, and have its changes reviewed like code, according to Anthropic. Anthropic suggests thinking of it as an overview of the codebase, or as an index pointing to other files where Claude can find more information as needed. Its content should follow the same rules as any prompt: be explicit, explain the why behind constraints, and show examples.